A greenhouse operator, Hana, wants Claude to comment on sensor readings. The prompt should be put together at the moment it is sent, and later she hopes to attach a photo of the plants as well.

The `ClaudeSDKClient.query()` method in the Python Agent SDK accepts more than a string. It also takes an async iterable of user message dicts, which lets her assemble the prompt at send time or include content blocks such as images. She writes an async generator and passes the result of calling it:

```python
import asyncio
from claude_agent_sdk import ClaudeSDKClient


async def message_stream():
    readings = {"Temperature": "25°C", "Humidity": "60%"}
    data = ", ".join(f"{name}: {value}" for name, value in readings.items())
    yield {
        "type": "user",
        "message": {"role": "user", "content": f"Analyze this sensor data: {data}"},
    }


async def main():
    async with ClaudeSDKClient() as client:
        await client.query(message_stream())
        async for message in client.receive_response():
            print(message)


asyncio.run(main())
```

Claude Code begins answering the first yielded message on arrival, so all the readings belong in that one message.